**How Claude Code parses `wslInheritsWindowsSettings`**

`wslInheritsWindowsSettings`, the managed key that points Claude Code on WSL at the Windows policy chain, is parsed as follows on Claude Code v2.1.282 or later. The values `true` and `false` work with or without quotes, and `null` removes the key. Any other value in an admin-controlled Windows source makes that source count as a present admin document with the chain turned on. Claude Code then skips `/etc/claude-code` as well as HKCU, and a startup warning names the key.

```json
{
  "wslInheritsWindowsSettings": "true"
}
```